A user who says "change the ticket tool" has asked about one part of a plugin, so Claude should keep to the sections that concern it, leave unrelated items out and not scan the whole plugin. A user who wants to modify the plugin broadly gets a different treatment: Claude first learns the present configuration from the plugin's files, then asks what should change. These are the rules for scoped customization and general customization respectively in cowork-plugin-customizer, a skill in Anthropic's cowork-plugin-management plugin.